An auction house's lot-description service has its Okta server registered with Anthropic and a service account waiting. The developer still needs the piece that says which account, workspace, scope and lifetime apply to an accepted token.

That piece is the federation rule of Workload Identity Federation, which exchanges Okta JWTs for short-lived Claude API access tokens. Anthropic's example rule for Okta reads:

```json
{
  "name": "okta-pipeline",
  "issuer_id": "fdis_...",
  "match": {
    "subject_prefix": "0oa1b2c3d4e5f6g7h8i9",
    "audience": "https://api.anthropic.com"
  },
  "target": { "type": "service_account", "service_account_id": "svac_..." },
  "workspace_id": "wrkspc_...",
  "oauth_scope": "workspace:developer",
  "token_lifetime_seconds": 600
}
```

The `issuer_id` (`fdis_...`) refers to the registered Okta issuer. The `target` maps matching tokens to a service account (`svac_...`), and `workspace_id` (`wrkspc_...`) names the workspace. The example sets `oauth_scope` to `workspace:developer` and `token_lifetime_seconds` to 600. He replaces the placeholder IDs with his own and puts his Okta app's Client ID in `subject_prefix`.